**Worked example: a week with the "toggl" skill**

Suppose someone keeps their hours in Toggl Track and has added the Toggl Time Tracker plugin from the Claude marketplace. The plugin contains a single skill, called "toggl", and its description lists the kinds of request it is meant for. Walking through a week shows how everyday requests line up with that list.

On Monday morning the user writes, "Start a timer." Starting a timer is the first case the skill's description names. Before lunch they ask whether a timer is still going, which matches "check what's running". At the end of the afternoon they ask to stop the timer, another case named in the description.

On Wednesday they realise they worked for a while without a timer and ask to log that time. Logging time is on the skill's list, and "log hours" also appears in the plugin's one-line summary.

By Friday they want to see where the week went. The skill's description covers requests to see time reports, and the plugin's summary mentions weekly summaries among the things it offers from Toggl Track.

Each request in this week maps to a use that the "toggl" skill's description states outright: start a timer, stop a timer, log time, check what's running, see time reports.